**Prefill is out on my model. What do I use to control the response format?**

You have three replacements. Prefill means ending a Claude API request with a partly written assistant message, and Claude 4.6 and later models and Claude Mythos Preview answer it with a 400 `invalid_request_error`. On those models, choose from these:

1. Use structured outputs, provided that your model supports the feature.
2. Write instructions in the system prompt that describe the output you want.
3. Set `output_config.format` on the request.

Check model support before picking the first option, since it carries that condition. Whichever route you take, delete the prefilled assistant message too, because these models require the conversation to end with a user message.